**`tasks/cancel` is cooperative**

`tasks/cancel` is the request a Model Context Protocol client sends to ask that a task be stopped under the MCP Tasks extension. The server acknowledges it with an empty result and honors it when possible. Cancellation is cooperative, so the acknowledgment does not guarantee the outcome: the task may still reach a terminal status other than `cancelled`.